On Monday morning, Kwame finds that his language school's Voiceflow assistant is sending enrollment questions down the path meant for billing. It also greets some students with a blank where their name should be. He needs to find out why.

The Voiceflow plugin for Claude includes a skill for this, `voiceflow-debug`. It diagnoses broken Voiceflow behavior from three kinds of evidence: configuration, traces and transcripts.

The plugin's listing on claude.com names the cases that the skill is meant for: "wrong routing, failed tools, empty values, or unexpected answers." Kwame's trouble matches two of them. The misdirected enrollment questions are wrong routing, and the missing names are empty values. With the plugin added to Claude, he describes both symptoms, and the skill's diagnosis draws on the agent's configuration, traces and transcripts.